`com.anthropic:anthropic-java` identifies the Anthropic Java SDK: `com.anthropic` is the group ID and `anthropic-java` is the artifact ID. Declaring this dependency adds the Java client library for the Claude API to a build. Gradle takes the coordinates and version 3.27.0 as one colon-separated string:

```kotlin
implementation("com.anthropic:anthropic-java:3.27.0")
```

Maven projects declare the same group, artifact and version in a `<dependency>` element.